**"Logging in isn't set up" on a fresh server**

A developer working on a language-tutoring product opens her team's newly installed agent server in a browser. The page tells her that logging in isn't set up on this server. She reloads, switches browsers, and considers trying the server API key she has in her notes.

The message comes from the console, the webpage that a self-hosted Claude Managed Agents server serves at its API address. It means an administrator needs to set up sign-in. The key is no substitute, since the console doesn't accept it.

What she can do is pass the job to an administrator, who does it once: set up single sign-on including the terminal login, serve the console over HTTPS, and add the console's address to that application in the identity provider. She can then return and click **Continue with SSO**.